Some capabilities come and go while an agent is working, for instance a calendar that connects mid-run. To offer a tool only while it is usable, create the Anthropic Python SDK tool runner with `betas=["inline-tools-2026-09-15"]` (a beta) and adjust the tools as you handle each message. Below, `calendar` is your own object and `find_free_slots` is a function tool; `add_tools()` brings it in, and `remove_tools()` takes it out using either the tool or its name.

```py
for message in runner:
    if calendar.just_connected():
        runner.add_tools(find_free_slots)
    if calendar.just_disconnected():
        runner.remove_tools("find_free_slots")
```